# One week with a Safety Case, seen from your tooling

When Anthropic sends your organization a Safety Case, a clock of 7 calendar days starts. Within it your team has to notice the case, investigate it, and respond. The Safety Cases API, a beta part of the Compliance API, lets your own software handle each of those stages over HTTP. The table follows a tool on Claude Platform that holds a Console Admin API key.

| Stage | What the tool does | What permits it |
| --- | --- | --- |
| Notice | Lists and reads Safety Cases and Safety Notices | `read:compliance_review_cases` |
| Investigate | Reads the flagged messages | An access token |
| Respond | Sends the team's response | `write:compliance_review_cases` |

**Notice.** The list lives at `/v1/compliance/review/cases`, and a single case is fetched with `GET /v1/compliance/review/cases/{case_id}`.

**Investigate.** The case record is not enough to see what was said. Neither a Safety Case nor a Safety Notice ever holds the prompt or the response of a message, so the read scope does not reveal that text. The tool gets an access token in order to read a flagged message.

**Respond.** Answering a case is a write, covered by the second scope.

Nobody picks these two scopes by hand. A Console Admin API key receives both automatically, on the condition that it is created while the Safety Cases API is available to the organization.

One rule spans all three stages: each request carries the `anthropic-version` header. That holds on the Claude API, and equally on Claude Platform on AWS and Claude Models on Google Cloud (Anthropic managed), where the API is also in beta.